With `allowed_step_up_scopes`, an operator of self-hosted Claude Managed Agents lists the values that an MCP server may ask for beyond the scope of the credential, by returning an `insufficient_scope` error. The field sits in an entry of `agent_identity.wag.authorization_servers`, the list used for workload authorization grants, and its default is none. Its reach is broad: provided the OAuth authorization server allows it, every MCP server under that entry can have the listed values added to the token of any agent, and no person approves the addition.